**Storing several allowed organizations in the Windows registry for Claude Desktop**

A list of organization UUIDs looks like a fit for REG_MULTI_SZ, but that multi-string type is the wrong one for Claude Desktop's login restriction on Windows. The whole list goes in as JSON text inside one ordinary string value, REG_SZ. Administrators on Team or Enterprise plans can write it machine-wide under HKLM with `-PropertyType String`:

```powershell
New-ItemProperty -Path 'HKLM:\SOFTWARE\Policies\Claude' -Name forceLoginOrgUUID -PropertyType String -Value '["<uuid-1>","<uuid-2>"]' -Force
```

The value this creates is `forceLoginOrgUUID`, the key that makes login require membership in a listed organization.